**Usage and Cost Analytics API: what it offers over the legacy Claude Enterprise reports**

The Usage and Cost Analytics API (beta; `/analytics/usage` and `/analytics/cost`) returns every group in every time bucket, where the legacy `usage_report` and `cost_report` keep only the top 100 per bucket. It groups by `actor` (the identity behind a request) or `actor_type` alongside other dimensions, on both usage and cost. Rows can be ranked by a metric you choose across the whole range, or ordered by time bucket. The same integration serves Claude Console organizations. Organizations with access to project tags also get usage and cost by claude.ai project and project tag.